The verdict in an Inference hooks file check (beta, Claude Enterprise) takes one of two values, returned by the organization's AI security server for a claude.ai upload:

* `allow`: the file proceeds as usual.
* `deny`: that upload is refused, so Anthropic doesn't store the file or pass that upload to Claude.

A deny has a gap. If the app also sent the file's text along with the message, denying the uploaded copy might not stop that text.